# How Token Weather was built, stage by stage

Token Weather is a mod for Claude Code, shared in the anthropics/claude-code-playground repository, that draws a context-window forecast above the prompt. It was built with Claude in Claude Code, and its README records these stages.

**The idea.** Claude wrote ten ideas for mods, and Token Weather was one of them. The pitch said developers would share it because it looks good in a screenshot and answers "why did Claude forget that?" at a glance. It also admitted an open point: "I haven't confirmed which event or call gives the token counts, so that needs a check."

**The build prompt.** One prompt chose this idea and two others by number: "implement 1,2,7. give me zips for them. test them in claude code and get me screenshots of what they look like when used." The transcript was not shared, since the build ran in an internal workspace.

**Finding the counts.** The build settled the open point with `$.session.usage()`, which returns the same figures as the Claude Code status line. The mod therefore shows real numbers rather than an estimate.

**Changing the chart.** The idea called for the `Svg` element, which the terminal can't draw, so the chart became a row of block characters.

**Testing.** Test runs and screenshots used Claude Haiku 4.5, whose 200k window lets the forecast change within a few turns. On a test repo of five 42 KB source files, three turns that each read more files took the band from ☀ 18% to ☂ 67% and then ☇ 81%.